**So stakeholder-summary works from the existing review memo and doesn't analyze the contract again, right?**

Right. In the commercial-legal plugin of Anthropic's claude-for-legal repository, the full review memo comes from other skills: vendor-agreement-review and saas-msa-review. The stakeholder-summary skill sits downstream of them. Its job is to read the memo they produced and compress it into a short summary for a business stakeholder. The instruction to Claude is direct: "Don't re-review the contract — read the review." The analysis of the agreement belongs to the upstream review skills, and the summary is built from their findings.